`/employment-legal:log-leave` and `/employment-legal:leave-tracker` are the leave management commands in the employment-legal plugin of Anthropic's Claude for Legal. The first adds a new leave to the leave register. The second checks open leaves for deadline alerts. Alongside the commands, a scheduled agent that is also named leave-tracker monitors open leaves with hard deadlines on a weekly basis.